**Q: So, my plan was a strict schema for Zoom Smart Embed events, but a teammate says extra fields can turn up and the parser ought to tolerate them. Are they right?**

Your teammate is right. The Smart Embed Event Contract in the partner-built Zoom plugin for Claude states that additional flags can appear in events, and it gives `enableAutoLog` behavior fields as an example. Its security and resilience advice says to "Keep a permissive parser for new optional fields."

A permissive parser is one that accepts an event even when it carries optional fields the code did not expect. A schema that rejects every unrecognized field would run against this advice, because an event carrying an extra flag such as `enableAutoLog` could be refused.